Two pharmacologists ask an AI nearly the same question, yet one consistently gets more useful results. The other uses several AI tools, wants methods that carry across all of them, and worries about letting software make her calls.

"Build good habits for working with AI," a section of AI Fluency for Scientists (beta) on Claude Academy, starts from the point that how you work with an AI affects the result as much as what you ask for. It teaches seven habits. They apply to any task and any AI tool, so they remain useful to her outside Claude. The habits are meant to get better results while keeping the scientist in control, with the thinking and the decisions staying hers.